**Decision guide: choosing schedules for a fleet of deployments**

Planning many recurring jobs on Claude Managed Agents (beta, `managed-agents-2026-04-01`) raises three questions before any scheduled deployment is created. A scheduled deployment pairs an agent and environment with a cron `expression` and an IANA `timezone`, and starts a session each time it fires.

**Should the job follow people's local clocks?** If a report is tied to a local hour, name the local zone. Matching is done on literal wall-clock time, so `"0 20 * * *"` with `America/New_York` means 8:00 PM in New York all year, whether EST or EDT is in force. You need no seasonal edits to the expression.

**Would a missed or repeated run cause harm?** Daylight saving transitions disturb the early morning hours of zones that observe them.

| Day | What happens to the clock | What the deployment does |
|---|---|---|
| Spring forward | A time such as 2AM does not exist | Skips that firing |
| Fall back | Some times occur twice | Fires twice |

When neither result is acceptable, there are two remedies. Move the job out of the 1-3AM local window, which preserves a local-time schedule, or express the schedule in UTC. A job that tolerates an occasional gap or repeat can stay where it is.

**How many deployments will the design need?** One organization may hold at most 1000 scheduled deployments. A design that creates one deployment per customer, for instance, reaches that ceiling at a thousand customers. Count the expected total early, and contact Anthropic support if you need more than 1000.